The growth-pulse output template, used by that skill in Anthropic's Small Business plugin, has a rule for parts of the report that have nothing to show. Its wording is: "Omit any section with no data. Never print an empty header." Claude therefore leaves out both the heading and its body when no data exists for it, instead of showing a title with blank space beneath.